`SessionStore`, the Claude Agent SDK interface for mirroring session transcripts to external storage, has six methods. Two are required: `append` and `load`. Four are optional: `listSessions`, `listSessionSummaries`, `delete`, and `listSubkeys` in TypeScript, which are spelled `list_sessions`, `list_session_summaries`, `delete`, and `list_subkeys` in Python. A Python adapter can leave an optional method out or have it raise `NotImplementedError`. The TypeScript package `@anthropic-ai/claude-agent-sdk` exports the interface together with `SessionKey`, `SessionStoreEntry`, and `SessionSummaryEntry`.

```typescript
import type {
  SessionStore,
  SessionKey,
  SessionStoreEntry,
  SessionSummaryEntry,
} from "@anthropic-ai/claude-agent-sdk";
```